**From first test to managed rollout: the structure of Anthropic's government webinar**

Having access to a model and rolling it out to a department's teams are separate steps in the agenda of "Best Practices for Government: Expanding Claude Across Your Department," a webinar that Anthropic listed for January 20, 2027. Anthropic presented the session as a practical walkthrough with two endpoints, a first test and a managed rollout. The products to be rolled out were Claude Code and Claude Desktop, and the platform could be Microsoft Foundry, Amazon Bedrock, or Google Cloud's Agent Platform.

Three agenda items divide the work into what, who and how.

The first was titled "What you need beyond model access." According to this item, a department that can already use Claude still has setup to do in four places: its gateway, its cost tracking, its managed settings and its device rollout.

People were the subject of the second item. For every area of the rollout, the webinar was to cover who can say yes and who does the work, so that both the approval and the execution have someone attached to them.

The third item dealt with getting started. Attendees were promised a simple roadmap together with a template worksheet, which each of them would complete with the details of their own department.